**Resuming a Claude turn is just another Messages call, right? I'd like to drop a beta header and tidy up some earlier content blocks while I'm at it.**

Neither edit is allowed. Under Resumable Messages (beta, header `resumption-2026-10-08`), a resuming request, the one that sends the resumption token to continue a turn, must keep these the same:

- the beta headers
- the user profile
- the complete blocks
- every field outside the changeable list

That list is `max_tokens`, `stream`, `server_timeout_minutes`, `service_tier`, `thread`, `cache_control` (apart from the top-level value on a thread continue request), `thinking.block_binding`, and the authorization tokens in `mcp_servers`.

The exceptions are the latest `container` ID and the specific changes documented for combining Resumable Messages with other features and for refusals and fallback.